A user who first tested a quick idea or a single shot and later returns with a full ad, a multi-shot film or a set of campaign variations is showing real reliance on a creative agent. That progression toward larger, more important projects lies behind the metric Runway cares about most, which is the amount of their work people entrust to the agent over time. The agent being measured is Runway Agent, which uses Claude as its reasoning layer.